The `anthropic_beta_workspace` data source in the Anthropic Terraform provider takes two arguments. `workspace_id` is required and is a String holding the ID of the Workspace. `betas` is optional and is a List of String; its values are sent in the `anthropic-beta` header in addition to the provider's own `betas`.

```hcl
data "anthropic_beta_workspace" "example" {
  workspace_id = "<ID of the Workspace>"
  betas        = ["efs-2026-10-01"]
}
```